"Your organization requires approval each time this tool is used." appears on an approval card in Claude for Outlook when the admins of the user's Claude organization have removed the "Always allow" button. This can happen when the add-in connects directly to Anthropic. Admins may remove the button for every connector, for a single connector, or for only some of a connector's tools. Claude then asks for approval each time, even if the user had selected "Always allow" for that connector before.